**People keep mentioning "the 4Ds" when they talk about Claude Academy's AI Fluency courses. What are they, and where are they taught?**

The four Ds are Delegation, Description, Discernment and Diligence, and together they make up the 4D framework that Claude Academy teaches in its AI Fluency courses. The foundations course is "AI Fluency: Framework and foundations". It has 14 lessons and 1 quiz, takes 4 hours, and teaches you to use the framework to collaborate with AI effectively, efficiently, ethically and safely. Other AI Fluency courses apply the same framework to particular audiences, such as students, educators, nonprofits and small businesses.